A plugin limited to a group of members may be on a Bundle's list today, yet once it is taken off, the API is unable to put it back on. For an organization with restricted changes, re-adding might fail for every plugin. Both cases are reasons to check before leaving an ID out of a Claude Tag Bundle plugins update, the beta Claude Tag API operation that Claude Enterprise organizations use to change what Claude loads in Slack.